**Q: Halfway through a long MCP task, my server needs the user to confirm something. Do I have to open a second channel so the server can push a prompt to the client?**

No. MCP Tasks handles this within polling, with no second connection and no unsolicited server-to-client messages. When the task needs input, such as an elicitation asking the user to confirm, its status changes to `input_required`. The client's `tasks/get` response then includes an `inputRequests` map holding the elicitations or other server requests.

The client gathers the answers and sends them as `inputResponses`, together with the `taskId`, through `tasks/update`. The server acknowledges the update, and the client goes back to polling with `tasks/get` until the task ends.